With a demo tomorrow, Jun wants his restaurant-reservations integration for Claude live on the internet as quickly as possible. His teammate Alba writes Python and wants something she can move to whichever host the company picks later.

For a remote Model Context Protocol (MCP) server, the `build-mcp-server` skill in Anthropic's mcp-server-dev plugin names a route for each of them. It lists Cloudflare Workers as the fastest deploy, going from zero to a live URL in two commands, with instructions in `references/deploy-cloudflare-workers.md`. That fits Jun's deadline. The portable Node/Python option is in `references/remote-http-scaffold.md`, which uses Express or FastMCP and runs on any host, matching what Alba wants. Both routes come under the skill's default recommendation, a hosted service speaking MCP over streamable HTTP, which it advises unless the server must touch the user's local machine.